A freelance front-end developer named Tomasz is copying setup code for a Zoom diagnostics page from two places. One example names the option that selects the renderer one way, the other example names it differently, and he cannot tell whether he has misread something.

He has not. The partner-built Zoom plugin in Anthropic's knowledge-work-plugins repository lists this among the compatibility risks in its Probe SDK versioning and compatibility reference. It calls the problem renderer option naming drift: across Zoom Probe SDK docs and examples, the option appears as both `type` and `rendererType`. The reference names the two spellings without declaring either one correct. Its safe upgrade checklist gives Tomasz a way to check, by comparing the get-started docs, the API reference and the sample repo's behavior, and by validating all renderer targets in his browser matrix.